**Q: What share of organizations run AI agents on multi-stage work?**

The figure was 57%, or more than half, in the survey that Anthropic and the research firm Material conducted for the 2026 State of AI Agents Report. That is the share of organizations that deployed agents for multi-stage workflows as of Anthropic's December 9, 2025 summary. The same finding put 16% as running cross-functional processes, meaning agent-driven processes that reach across multiple teams. Both numbers come from a sample of over 500 technical leaders across industries and company sizes.